`validate-hook-schema.sh` is a utility script in the hook-development skill of plugin-dev, the Claude Code plugin development toolkit in the anthropics/claude-plugins-official repository. It validates `hooks.json` configuration files, looking at whether their structure is correct and whether they contain common issues. The script takes the path of the file as its argument:

```bash
./validate-hook-schema.sh path/to/hooks.json
```